When a Claude Code plugin calls a host such as `api.example.com` and its author wants `claude plugin validate` to list that host, the declaration goes in the manifest, `plugin.json`, as `"network": { "hosts": ["api.example.com"] }`. Entries follow `sandbox.network.allowedDomains` syntax, but declaring a host neither grants access to it nor blocks anything. The `network` field is available from Claude Code v2.1.328 onward.